On Monday the service had three tasks. On Tuesday, after on-call engineer Bea re-ran the provisioning script to ship a configuration change, it had one. The service is Claude apps gateway on ECS Fargate, deployed with `setup.sh` from the `examples/gateway/aws` bundle in the `anthropics/claude-code` GitHub repository.

Re-running `setup.sh` on a deployed service resets the task count to 1 unless the `DESIRED_COUNT` variable is set. Bea's fix is to check the service's task count and set `DESIRED_COUNT` to that number, 3 in her case, before she re-runs the script. The same step applies ahead of every later re-run. The bundle is a working example for customer-managed infrastructure rather than a supported production deployment, meant to be reviewed and adapted.